`handle_item()` is the Python SDK method that processes one claimed work item for a self-hosted worker in Claude Managed Agents (beta). TypeScript spells it `handleItem()` and Go spells it `HandleItem()`. A work item is an entry claimed from the environment's queue for a session. Given one, the method downloads skills, runs tool calls, posts the results back, and returns. In a webhook-triggered deployment, the handler drains the queue after `session.status_run_started` fires and calls this method for every item it claims.